The Claude Academy tutorial "Claude for nonprofits in action: getting started" follows an operations lead who is new to Claude. Her first step is a request that Claude learn where her organization keeps everything. That opening request sets the rest of the example in motion: Claude asks questions, she connects a tool, and the resulting map of the organization's locations goes into memory.